"Find my calendar for tomorrow," an event planner types in Cowork, and Claude calls an O365 MCP connector to get it. The firm's developer, tracing this request, wants to know where her checking service gets a say, including on the finished schedule.

With Inference hooks in a Claude Enterprise organization, her service is the AI security server, and the flow waits for its allow or deny verdict at three points. The first is when the prompt arrives. The second is when Claude calls the tool, which is hooked only with **Validate tool calls** on. The third is when the tool result returns from the connector.

Claude's final response back to the application, here the schedule for tomorrow, is not hooked today. Her rules have to act on the prompt, the tool call or the tool result.